Daniel manages infrastructure for an insurance software firm. His engineers keep saying that they "need higher limits" on the Claude API, yet nobody can say which limit or at what time of day the pressure builds.

The rate limit use visualizations on the Claude Console's Usage page, at platform.claude.com/usage, give him evidence. They plot input and output tokens per minute against the current limits for a chosen model, and they serve three purposes: determining when the organization hits peak use, identifying which specific rate limits need to be increased, and working out how to increase the caching rate, meaning the share of input tokens read from the cache. Daniel finds the peak hours, sees whether the input limit or the output limit is the tight one, and checks the cache rate. The Developer, Billing, and Admin roles can view these charts.